**Q: So say somebody does the thing we wanted halfway through the series. I'd expect the email-sequence skill to plan for taking them out. Does it? And can they ever land back in it?**

It does plan for that. The email-sequence skill in the Marketing plugin of Anthropic's knowledge-work-plugins repository has Claude define exit conditions: once a recipient converts by completing the desired action, they are removed from the sequence. Claude is also told to define what "conversion" means for that particular sequence.

Coming back is covered by re-entry rules, which state whether someone can re-enter the sequence and under what conditions. The skill's example reads: "if a user churns again 90 days later, re-enter the win-back sequence".